**Someone told me the Covered Models retention rule is an Anthropic-platform thing, so staying on Amazon Bedrock sidesteps it. True?**

That's mistaken. The data retention requirement for Covered Models applies on Amazon Bedrock and on Claude Platform on AWS, so picking one over the other doesn't remove it. Covered Models are the models that carry this model-specific requirement, and Claude Opus 5.6 is one of them.

The platforms do differ in other ways: AWS is the data processor on Bedrock, and Anthropic is an independent data processor on Claude Platform on AWS. On Claude Platform on AWS, Covered Models require 30-day data retention unless your organization qualifies to use them under Zero Data Retention (ZDR). Your Anthropic account representative can tell you whether you qualify.